**Getting a reply that matches a JSON schema**

An app that needs Claude's answer in a fixed JSON shape can add a schema to `output_config` in its Claude API request. When the model is Claude Opus 5, identified as `claude-opus-5`, the reply conforms to that schema once it is finished. The same promise does not extend to models later than Claude 5.5, whose replies might depart from the schema, a case that the response's `stop_reason` reports as `schema_enforcement_failed`. The name of this schema-following capability is structured outputs.